**Q: If I work through the first run of Claude Agent SDK cookbook recipes in order, what will I have learned?**

That run is called the foundations sequence, and in Anthropic's claude-cookbooks repository it covers five areas. The first is core fundamentals of the Python SDK: `query()` and the `ClaudeSDKClient` and `ClaudeAgentOptions` interfaces. The second is tool usage, from basic WebSearch to complex MCP server integration. It then teaches multi-agent orchestration with specialized subagents and coordination, enterprise features that use hooks for compliance tracking and audit trails, and integration with external systems via the Model Context Protocol (MCP). Each recipe builds on the previous one, moving from a basic agent to multi-agent systems.